`approve()` in the Python SDK snippet below is a function the developer writes for a Claude Managed Agents (beta) session. It asks a person or applies the developer's own rule, and it should deny when nobody is attending. The snippet runs in the stream loop for each tool-use event, and `confirmed` is a set of IDs already confirmed in the session.

```python
if event.evaluated_permission == "ask" and event.id not in confirmed:
    confirmation = {
        "type": "user.tool_confirmation",
        "tool_use_id": event.id,
        "result": "allow" if approve(event) else "deny",
    }
    client.beta.sessions.events.send(session.id, events=[confirmation])
    confirmed.add(event.id)
```